About 10 seconds should pass between starting a Westlaw Deep Research run and checking on it for the first time, since the server is still setting up. The check needs the `conversation_id` that `legal_research_start_deep_research` returned, which Claude is told to keep for later calls:

```
legal_research_check_deep_research_status(conversation_id)
```

This sequence of saving the ID, waiting, and calling check_deep_research_status is prescribed by the CoCounsel Legal plugin's `cocounsel-legal:deep-research` skill.